**I always price cache reads at a tenth of the input rate. For 40,000 cached tokens on Claude Opus 5.6 I get $0.016. Correct?**

That's double the real figure. The cache read multiplier depends on the model. A tenth is right for Claude Opus 5 ($0.50 against $5 per million), but on Claude Opus 5.6 it is 0.05 of the $4 base input rate: 40,000 × $4 × 0.05 / 1,000,000 = $0.008 USD.

Take a 1-hour Claude Managed Agents session on Claude Opus 5.6 with 50,000 input and 15,000 output tokens, where 40,000 of the input tokens are cache reads. You pay $0.04 for the 10,000 uncached tokens, $0.008 for the reads, $0.30 for output, and $0.08 for runtime. The total is $0.428 USD, compared with $0.58 without caching.